**How to scale a member back to read-only on the Security posture page in claude.ai**

Suppose a member has finished a stint of attesting and should now only read the page. The target is **Can view**, a setting in the **Security posture** row on a custom role's **Admin permissions** tab. It allows seeing the page and excludes attesting, clearing attestations and turning the page off and on. The row is not available on a HIPAA-ready Enterprise plan, so these steps do not apply there.

1. **Check the role type on the Members page.** The custom role route works only for role type **Custom**. If you change the member to **User** or **Admin** as part of the cleanup, custom roles stop giving any access to the page, including read access.

2. **Open the Roles settings page.** It is under **Organization settings** at https://claude.ai/admin-settings/roles, and it is where custom roles are edited and assigned to groups.

3. **List every source of access the member has.** When more than one fits, the first in this order wins:
   - **Owner**, **Primary owner**, or a custom role with **Owner access**
   - **Can manage**
   - **Can view**

4. **Remove the higher sources.** Adding **Can view** is not enough. A member who still has **Can manage** can keep attesting, clearing, and replacing or deleting comments. One who still has **Owner access** can keep turning the page off and on.

5. **Leave Can view in place.** A member whose roles give none of the three kinds of access cannot see the page.

After the change, the member still reads every comment that the page displays to an Owner.